Someone on Claude's Free plan has the same listed context window as any paid subscriber, described on Anthropic's pricing page as "Up to 1M varies by model". Model access is where Free differs. A Free user can work with Sonnet and Haiku, which every plan provides, but using Opus requires a plan other than Free: Pro, Max, Ultra, Team or either version of Enterprise.